**What `cargo fmt` won't tidy in Anthropic's Rust SDK**

Running a plain `cargo fmt` leaves several imports from the same crate unmerged, so contributors to Anthropic's Rust client run `./scripts/format` to get a single `use` per crate, a rule that covers examples as well. Since rustfmt does not touch `json!` contents, authors shape them as JSON: `json!({ "a": 1 })` when one line is enough, one key per line when it isn't. Modules that have children live in `foo/mod.rs` instead of a `foo.rs` next to `foo/`. All three conventions are style notes of the anthropic-sdk-rust repository.

```sh
./scripts/format
```